Reproducing, editing or defending a figure months after it was made requires knowing which code produced it and in what environment. Claude Science, Anthropic's beta product for scientific analysis, attaches both to its artifacts, whether they are figures, tables or notebooks, with the aim that any teammate can recreate the result. This record of how a result came about is what Claude Science calls provenance.